**`docker compose logs tunnel-client` as a connection check**

`docker compose logs tunnel-client` prints the tunnel client's log, which shows whether Anthropic accepted the connect token of a Claude Enterprise MCP tunnel. Filter it after starting the stack:

```bash
docker compose logs tunnel-client | grep -E "relay authenticated|at capacity"
```

Expect `relay authenticated` lines that list your route names and no `at capacity` line. The check has a limit: it doesn't establish that the domain and the certificate are correct. Only a tool call through the tunnel proves that.